**`deployment_id` on List Sessions**

`deployment_id` is an optional string query parameter of List Sessions, the Claude API endpoint `GET /v1/sessions` in the Managed Agents beta. When it is set, the response holds the sessions created by the deployment with that ID. In the curl command below, the `DEPLOYMENT_ID` shell variable stands for your own deployment's ID.

```bash
curl "https://api.anthropic.com/v1/sessions?deployment_id=$DEPLOYMENT_ID" \
    -H 'anthropic-version: 2026-10-21' \
    -H 'anthropic-beta: managed-agents-2026-04-01' \
    -H "Authorization: Bearer $ANTHROPIC_API_KEY"
```